# Worked Example: A Quarterly Report in Claude Desktop on Claude for Government

Dana, a program analyst, uses Claude Desktop on Claude for Government to prepare a quarterly report. The example follows where her work ends up.

**Starting in a project.** Dana has a project named Quarterly Reporting. Chat (simple conversations) and Cowork (longer tasks with a local workspace folder) use the same list of projects, so she finds it in either mode. Her colleague Raj cannot open it, since projects are not shared between users.

**Asking a question in Chat.** The project's memory, which holds short notes carried between sessions, includes her preference for one-page summaries. When she opens a Chat conversation inside the project, that conversation can read the memory.

**Choosing where results land.** Dana wants the finished tables in her own reports folder. She attaches that folder to a Cowork task and asks Claude to save the files there. An attached folder is one of several places where Claude creates files on the device. Another is the working folder that each task or conversation has inside the application data directory, which is `%LOCALAPPDATA%\Claude-3p` on her Windows machine. For artifacts, the interactive pages that Claude writes, the location is the user files directory, `~/Claude` by default.

**Building the briefing deck.** She makes a deck with Design and Slides. It opens on her device, outside the sandbox virtual machine that runs shell commands, and Claude Desktop stores it in the application data directory.